**Design note: comparing Claude rate limits across two organizations**

A company has one organization on Claude Platform on AWS and another on Google Cloud (Anthropic managed). It wants a table that compares the Messages API rate limits of each model family, collected with the List Organization Rate Limits endpoint.

*Collection.* The AWS request is signed with SigV4 and names a workspace in a header:

```bash
curl https://aws-external-anthropic.$AWS_REGION.api.aws/v1/organizations/rate_limits \
    -H 'anthropic-version: 2026-10-21' \
    --aws-sigv4 "aws:amz:$AWS_REGION:aws-external-anthropic" \
    --user "$AWS_ACCESS_KEY_ID:$AWS_SECRET_ACCESS_KEY" \
    -H "x-amz-security-token: $AWS_SESSION_TOKEN" \
    -H "anthropic-workspace-id: $ANTHROPIC_AWS_WORKSPACE_ID"
```

The Google Cloud request carries an access token printed by gcloud:

```bash
curl https://claude.googleapis.com/v1/projects/$ANTHROPIC_GOOGLE_CLOUD_PROJECT/locations/global/claudeOrganization/invoke/v1/organizations/rate_limits \
    -H 'anthropic-version: 2026-10-21' \
    -H "Authorization: Bearer $(gcloud auth application-default print-access-token)"
```

*Join key.* Rows for model families are matched on `group.id`. For a model group, this opaque identifier (`rlg_01VPTCmyiu5ZLsWkcxYG2pY8` is an example) has the same value in all organizations and is permanent. `group.display_name` supplies the row label only, since a name like `Claude Sonnet 4.x` may change. The entry's top-level `id` cannot join the two sets, because each organization has its own value.

*What the entry `id` is kept for.* It is stored once per organization, where it is stable. Setting a workspace's overrides for a group requires passing it as `rate_limit_id`.

*Columns.* Each entry's `limits` array pairs a limiter `type` with its configured `value`. The table creates one column per limiter type found in the data and fills it with the number. `requests_per_minute` and `input_tokens_per_minute_cache_aware` are examples of such types, not a complete list, so the columns are not hard-coded.